An office manager is arranging a table tennis playoff for her colleagues and has found a plugin that draws up the matches. Before adding it, she is curious about what it is made of and whether it talks to an outside service.

The listing for Tournament Bracket Maker, a plugin in the Claude marketplace on claude.com, answers this under "What's included", where it names two components. The first is Pagespool for Graphviz, which connects to `api.pagespool.com`. The second is `tournament-bracket-maker`, described as being for use when someone organizes a tournament, cup, playoff or game night and wants the bracket, the draw or the plan of who plays whom. So the manager can see that adding Tournament Bracket Maker brings in both pieces, and that Pagespool for Graphviz is the one listed with a connection to `api.pagespool.com`.